# Timeline of a Lesson Build in k12-lesson-plan-creation

Anthropic's `k12-lesson-plan-creation` skill (GitHub repository anthropics/k12-teacher-skills) sets an order of work for Claude when a K-12 teacher needs a new lesson. This timeline follows the stages that lead to the finished documents.

**Clarify (Step 1).** Before asking anything, Claude reads the subject reference file, the document that holds the instructions for math, ELA, science or social studies. The teacher receives no more than 2 clarifying questions, selected according to that file's priority ranking. All remaining choices take the file's defaults, applied without comment.

**Ground in standards (Step 2).** If the Learning Commons Knowledge Graph connector is available, Claude follows the subject's section in `references/learning-commons-kg.md`. The calls come before any drafting, and the skill treats failing to call a connected graph as a critical failure. From each call Claude extracts only what that call specifies. No summary of the findings appears in chat; the work moves directly on.

**Build the lesson (Step 3).** Claude returns to the subject reference file, this time for its build section. Four things are governed there: curriculum branching, grade-band structure, section structure and non-negotiables. The skill's copyright guardrail, which requires original content, applies during this stage.

**Output (Step 5).** The documents are made in one turn. When that turn comes depends on the teacher's answer to the draft offer, which Step 4 defines as a choice between a full packet and a quick draft in chat. A teacher who chose the full packet triggers Step 5 immediately. A teacher who chose the draft triggers it in the turn where the draft is approved and the go-ahead is given.